**Can't find `SystemTextBlockParam` in the Anthropic C# SDK**

*I want my Claude system prompt as blocks instead of one string. I assumed the class would be `SystemTextBlockParam`, but it doesn't resolve. Am I missing a `using`?*

No `using` will help, because that type doesn't exist in the C# SDK. System blocks are ordinary `TextBlockParam` objects. The `System` property on `MessageCreateParams` has the type `MessageCreateParamsSystem?`, a nullable union that holds either a `string` or a `List<TextBlockParam>`. Both of these forms are valid:

```csharp
// as a string
System = "You are a helpful assistant.",

// as blocks
System = new List<TextBlockParam> {
    new() { Text = "You are a helpful assistant." },
},
```

Choose the list form when a block needs its own settings, such as `CacheControl` for prompt caching.